**Changed my PR Steward settings, but the open PR behaves the same. Why?**

*I flipped a setting on claude.ai a few minutes ago, and the agent is still watching my pull request the old way.*

The timing explains it. PR Steward, the agent that works on the GitHub pull requests you open, reads your personal settings at the moment it starts on a pull request. Those are the settings under **PR Steward** in **Settings > Code** on claude.ai. A change you make there applies to later starts.

For a pull request you opened that it's already watching, you can give instructions in a comment that begins with `@claude`. To stop it there, comment `@claude stop` or remove the `claude-pr-steward-watching` label.